Setup should halt when two things are true together: the company's organization processes protected health information (PHI), and the Verification Portal offers no other organization. The next move is a question to the Anthropic account team. In a different outcome, the portal supplies a second organization during setup for offering Enterprise Frontier Safeguards (EFS) on Claude Platform, by creating or linking it. The admin then finishes the rest of the steps in that organization for customer use.